The turn-scoped progress reminder for Claude Fable 5.2 is a system message that a harness appends after tool results, asking the model to tell the user briefly what it is doing. Anthropic tested it on multi-turn coding tasks, where it roughly halved the longest silent stretch. Tokens and time showed no noticeable increase. The reminder uses the beta `clear_at: "next_user_message"` setting (header `mid-conversation-system-clear-at-2026-08-21`) and needs a platform with mid-conversation system messages.